**Annotated script: what each line assumes when costing a Claude API call in Python**

```python
import anthropic

client = anthropic.Anthropic()
response = client.messages.create(
    model="claude-opus-5-5",
    max_tokens=1024,
    messages=[{"role": "user", "content": "Summarize prompt caching."}],
)
usage = response.usage
cache_writes = usage.cache_creation
writes_1h = cache_writes.ephemeral_1h_input_tokens if cache_writes else 0  # (a)
writes_5m = cache_writes.ephemeral_5m_input_tokens if cache_writes else 0
cost = (
    usage.input_tokens * 4.00                        # (b)
    + writes_1h * 4.00 * 2.0                         # (c)
    + writes_5m * 4.00 * 1.25
    + (usage.cache_read_input_tokens or 0) * 0.20    # (d)
    + usage.output_tokens * 20.00
) / 1_000_000                                        # (e)
print(f"Request cost: ${cost:.6f}")
```

**(a)** `usage.cache_creation` splits cache writes by duration. When it is absent, both counts fall back to 0.

**(b)** The figures $4.00 for input and $20.00 for output are Claude Opus 5.5 list prices. Another model needs its own.

**(c)** One-hour writes bill at double the input price and 5-minute writes at 1.25x. On Claude Opus 5.5 that works out to $8.00 and $5.00 per million tokens.

**(d)** The `or 0` covers an empty value. The $0.20 read price is 0.05x the input price, a ratio that belongs to Claude Opus 5.5; the multiplier differs by model.

**(e)** All prices are per million tokens, hence the divisor.

Fixed rates and top-level totals stop being correct in three cases. If `usage.speed` comes back as `"fast"`, fast mode rates replace the standard ones. On Claude Haiku 5.5, long context pricing ties the rates to each request's prompt length, measured with cache reads and writes included. With compaction or the beta advisor tool enabled, sum over `usage.iterations`, because some tokens appear only there, and price `advisor_message` entries at the advisor model's rates.